# Network settings for sandboxed commands in the Python Agent SDK

The Claude Agent SDK for Python can run Bash commands inside a sandbox, configured through `SandboxSettings`. The `network` key of those settings holds a `SandboxNetworkConfig`, which carries the network-specific rules. The rules have a defined scope: they govern sandboxed Bash commands when the parent `SandboxSettings` has `enabled` set to `True`. The WebFetch tool falls outside them and is controlled by permission rules.

`SandboxNetworkConfig` is a `TypedDict` declared with `total=False`, so any key can be left out:

```python
class SandboxNetworkConfig(TypedDict, total=False):
    allowedDomains: list[str]
    deniedDomains: list[str]
    allowManagedDomainsOnly: bool
    allowUnixSockets: list[str]
    allowAllUnixSockets: bool
    allowLocalBinding: bool
    allowMachLookup: list[str]
    httpProxyPort: int
    socksProxyPort: int
```

Two of the keys deal with domain names, and both default to an empty list. `allowedDomains` names the domains that sandboxed processes can reach without approval. `deniedDomains` names the domains they cannot reach. When the two lists conflict, `deniedDomains` wins.

The allowlist is enforced by a proxy built into the Claude Code sandbox, and that proxy decides from the hostname a process requests. In its default setup it neither terminates nor inspects TLS traffic, so a technique such as domain fronting can potentially get past the allowlist. Where that risk is unacceptable, a TLS-terminating proxy can be configured, and the secure deployment guidance for the Agent SDK explains how.